`next_page` is the only end-of-list signal from the Compliance API local session list, `GET /v1/compliance/apps/sessions/local`, because the response has no `has_more` field. Send its value as the `page` query parameter on the following request and stop when it is `null`; paging moves forward only. Claude Enterprise sessions from users' machines come newest first by `created_at`, with ties in a fixed server-side order, and each response holds at most `limit` items (default 100, max 500).